**Advice column: "It edited my code, then stopped to ask about money"**

*I typed `/claude-api latency-optimize make it faster` in my Claude API project. It changed two files without checking with me, said it had assumed I meant the chat endpoint, and then wanted permission before timing anything. Is this inconsistent? — Puzzled*

Dear Puzzled,

Three separate permissions are involved, and your message granted one of them.

Editing was covered. In this claude-api skill workflow, "make it faster", an idea to try and "find what you can" all count as a yes to edit the working tree. Had you sent the bare subcommand, a question, a request for links or "change nothing", you would have received a described diff and an offer to apply it. The edits you did get are uncommitted, and they arrive one change at a time or as individual patches, so you can revert either one alone. Both remain proposals until they are measured.

Spending was not covered. Timing runs that are billed wait for a yes. To avoid repeated questions, name a budget: it approves every run that fits inside it and nothing past it. Be aware that agreeing to start a sibling guide (a related workflow in the skill) carries no spending approval; its billed runs and sign-offs still need their own yes.

Committing was not covered either, and neither was switching branches. You will be asked before either happens.

As for the chat endpoint, the words after the subcommand are taken as your request and are not asked for twice. You left the target open, so the workflow picked something sensible, told you what it picked and kept going. If the guess was wrong, give it a path.